**HTTP 410 while paging through token usage**

An HTTP 410 partway through a multi-page usage report means the cursor expired after the underlying data refreshed, and the fix is to begin again at the first page. The cursor is an opaque string that goes in the `page` parameter, with all other parameters kept as they were. On `GET /v1/organizations/analytics/usage`, a beta Claude API endpoint that organizations with HIPAA readiness enabled cannot call, it arrives in `next_page` whenever `has_more` is true. The last page has `has_more` set to false and a null `next_page`.